# Principles and Measures of Success in the Problem-Selection Meta-Framework

Skill 9 of the scientific-problem-selection skill, found in the bio-research plugin of Anthropic's knowledge-work-plugins repository, rests on ten key principles. Each one prefers one approach to another. The framework favors systematic over ad hoc work, iterative over linear work, and integrated over fragmented work. It prefers documented plans to mental ones because writing forces clarity, and living documents to static ones. Thoughtful ranks above fast, prepared above surprised, flexible above rigid, and passionate above obligatory. Honest ranks above optimistic, on the grounds that rigor protects against wishful thinking.

The preference for living documents is reflected in the Living Documents Protocol, the framework's maintenance schedule. Once a year the researcher completes a workflow review, considers new projects through fresh Skill 1 ideation, archives old project documents and extracts lessons learned.

Skill 9 judges whether it has worked at three horizons. The immediate indicators are a clearer project vision, an honest assessment of risks, contingency plans for failures, compelling communication materials, alignment between project and values, and confidence in the problem choice.

At 6 months, major decisions should come faster, adversity should be handled productively, and no existential crises should have occurred. Level 2 evaluation, the regular strategic evaluation scheduled during decision tree planning, should be happening, and the project should be on track or pivoting smartly.

The 2-year indicators are published results or strong progress, dead-end projects avoided, multiple high-quality options at decision points, skills developed as planned, and a career trajectory aligned with goals. The framework calls time well-spent the ultimate measure.